An app for community gardens attaches its plot-registry tool afresh to every conversation, together with a pasted token. The developer wants the garden agent and its waiting-list helper to get their own tokens automatically.

Workload authorization grants, in beta for self-hosted Claude Managed Agents, do this: the server signs a JWT identifying the agent and trades it for an OAuth access token. Once the operator has set up the server, two developer steps come before the `wag` vault credential is created.

First, the MCP server is declared on the agent, not on the session, with its toolset, its exact URL and no `auth` field. Second, the authorization server is asked to allow the agent's ID and the ID of each subagent that calls the MCP server, here the waiting-list helper, for this MCP server and scope. Any further agent that calls the plot registry goes through the same steps.